**Q: Install commands for Anthropic's HR Plugin?**

There are two, run in this order:

```bash
claude plugin marketplace add anthropics/knowledge-work-plugins
claude plugin install human-resources@knowledge-work-plugins
```

The first command adds the marketplace from Anthropic's anthropics/knowledge-work-plugins repository. The second installs the HR Plugin from it, using the plugin's name `human-resources` followed by `@knowledge-work-plugins`. Once installed, the plugin gives you people operations help for recruiting, onboarding, performance management, policy guidance and compensation analysis. It is built primarily for Cowork, Anthropic's agentic desktop application, and also works in Claude Code.